**Paging through the Claude API's file list: page numbers or something else?**

*I assumed I could call `/v1/files?page=2`, then `page=3`, like most APIs I've used. Is that how it works?*

No, `page` on the List Files endpoint (`GET /v1/files`) doesn't take a number. It takes an opaque cursor, a string prefixed `page_` that you get from the `next_page` field of the previous list response. Make the first call without `page`, read `next_page`, and send that value back as `?page=`:

```bash
curl "https://api.anthropic.com/v1/files?page=$NEXT_PAGE" \
    -H 'anthropic-version: 2026-10-21' \
    -H "Authorization: Bearer $ANTHROPIC_API_KEY"
```

Here `$NEXT_PAGE` holds the cursor you received. Repeat until `next_page` comes back null, which signals that no further results exist. Because the cursor is opaque, pass it along unchanged instead of building your own.